A woodworking cut-list planner has a slider labelled "how hard should it reason?", which the developer wired to a token count on Claude Opus 4.5. Moving to Claude Opus 5.6 means rethinking what the slider controls.

Claude Opus 4.5 uses extended thinking, the manual mode of earlier models in which the developer sets `budget_tokens`. Claude Opus 5.6 uses adaptive thinking, and it is always on: the model itself decides how much to think, steered by the effort parameter. The slider should therefore drive effort, and an "off" position has no counterpart on Claude Opus 5.6.

The defaults differ too. On the Claude API, effort defaults to `high` for Claude Opus 4.5 and to `medium` for Claude Opus 5.6, so a request that never set effort drops a level after the switch. Claude Opus 4.5 is deprecated and retires on January 22, 2027.